**Where does Anthropic record why a GitHub Actions login was rejected? I can't find anything useful in the workflow log.**

Go to the authentication history page in the Claude Console, `https://platform.claude.com/keys/workload-identity?tab=history`, and find the entry for that attempt. In most cases it displays the deny reason for the failed Workload Identity Federation (WIF) exchange, which the `401` response keeps opaque. On the GitHub Actions side, the most common cause is a `sub` claim whose format doesn't match the federation rule. The end of `sub` changes with the trigger, among `ref:...`, `environment:...` and `pull_request`. When this mismatch is the problem, the entry shows `match_subject_prefix`. Compare the run's `sub` with the rule's `subject_prefix`.